**An allowed hostname could resolve to an internal IP. Which layer catches that?**

The container's network does. In the beta browser toolset for Claude's Python and TypeScript SDKs, the URL policy is a function that checks the URL of each `navigate` call, and it doesn't see where a name resolves. An egress policy, meaning outbound rules that the network of the browser's container enforces, covers that gap.

The same egress policy covers a second gap: request interception in your driver can't see every request the browser makes.

One limit depends on where the rules are enforced. Rules applied outside the container don't see loopback inside it, so they can't block traffic to `localhost` or `127.0.0.1` there.